Helena added asynchronous jobs to her Model Context Protocol server and made every slow request return a job handle, regardless of who was calling. A colleague with an older client reported responses it couldn't understand. MCP Tasks, the extension behind those handles, forbids this: a server must never return a task to a client that did not declare support.

Before responding with a `CreateTaskResult` (the response marked `resultType: "task"`), Helena's server has to verify that the client included `io.modelcontextprotocol/tasks` in its per-request capabilities. Those capabilities arrive in each request's `_meta`, in the `extensions` field of `io.modelcontextprotocol/clientCapabilities`. If the extension is listed there, the server may create a task. If it is missing, the server does not return one. The check matters because host support for the extension varies by client.